Priyanka administers developer tools at a logistics firm that keeps its code on a self-hosted GitLab server. She told engineers to add the team's Claude Code plugin catalog as `team/plugins`, and it didn't point at their server.

The cause is the shorthand. In `/plugin marketplace add`, a source written as `owner/repo` always means github.com. A Claude Code plugin marketplace on GitLab, Bitbucket, GitHub Enterprise Server or any other git host has to be added with its full URL, typed in a Claude Code session:

```
/plugin marketplace add https://gitlab.example.com/team/plugins.git
```

Priyanka should send the complete URL of the real repository. Each engineer also needs two things: `git` on their machine, and access to the git host from that machine.